Amazon Bedrock appears twice in the availability of thinking titles, the beta status lines that the Messages API streams during Claude's reasoning. The plain Amazon Bedrock entry reads beta for "All models". The Amazon Bedrock (`bedrock-runtime`) entry is also beta, but it names eighteen specific models. Four of them, Claude Opus 4.6, Claude Opus 4.5, Claude Sonnet 4.6 and Claude Haiku 4.5, fall under a warning: Claude 4.6 and earlier models might reject the `thinking-display-titles-2026-12-01` header there with a 400 error.